**Claude Fable 5.1 as the target of a mid-conversation upgrade**

Claude Fable 5.1 on the Claude API reads `thinking` blocks (the model's earlier reasoning, replayed in `messages`) that Claude Opus 5 or Claude Fable 5 produced, along with blocks from some other earlier models. A conversation can therefore move up to Claude Fable 5.1 partway through with no special handling. The API keeps the older blocks, feeds them to the model and counts them in input tokens. The response's `input_transformations` field, which reports blocks that were dropped or failed a check, comes back as `[]`.